Tropic offers Claude five tools named for suppliers, negotiation and insights, according to its Claude marketplace listing. The supplier tools are `get_supplier_intelligence` and `list_supplier_products`. One tool, `get_negotiation_playbook`, is named for negotiation. Two more carry the word insights: `list_expert_insights` and `list_market_insights`. These five sit within the 14 tools of a listing aimed at saving money on software and AI contracts.